**Charles Schwab connector**

The Charles Schwab connector in Anthropic's Claude for Financial Advisors connects Claude to Schwab Advisor Services custodial data. That data includes balances, positions, transactions, cost basis, alerts and money-movement status. With it, advisors can review client information, see which clients need attention and prepare for reviews. A connector is the part of the suite that gives Claude access to a provider an advisor relies on.